**Worked example: one skill, four delivery paths in Claude Code**

Dana has written a release-notes skill. Its body uses a `!` command (an embedded shell command) to gather recent changes, an `@` file reference to a template, and the `${CLAUDE_PROJECT_DIR}` placeholder. She traces what happens to those features in each setting she might use.

**Path 1: synced from claude.ai, cloud session.** Claude Code loads the skills enabled for her claude.ai account. The `!` command is able to run, subject to the usual permission checks.

**Path 2: synced from claude.ai, Cowork session on her desktop.** The body otherwise acts like a local skill's body, but her `!` line is replaced with the `disableSkillShellExecution` placeholder. Supplying the skill in another way wouldn't help, since Claude Code does this to every skill she supplies in that session.

**Path 3: synced from claude.ai, terminal or VS Code session.** The `!` command can run under the usual permission checks. Claude can also receive the `!` line, the `@` reference, and `${CLAUDE_PROJECT_DIR}` as literal text. A `${CLAUDE_SESSION_ID}` placeholder can come through the same way.

**Path 4: provided by an MCP server.** None of the three features is usable. Because the server supplies the content, an MCP skill has no `!` commands, no `@` file references, and no substitution for `${CLAUDE_PROJECT_DIR}` or `${CLAUDE_SESSION_ID}`.

Dana rewrites the body in plain instructions that tell Claude to collect the recent changes and read the template, so the skill doesn't rely on any of the three constructs.